Marta has spent six years building her cooking school's video archive. Her business partner suggests letting an AI assistant help manage it, and her first question is whether a careless request could erase or overwrite something without warning.

The Brightcove MCP server, which connects Claude to a Brightcove account, separates its tools by what they do. It exposes roughly 460 tools across the Brightcove platform. According to the Brightcove plugin's listing in the Claude marketplace, read-only tools run immediately. Tools that change or delete data are marked as destructive, so the assistant asks for confirmation before it runs them.

In practice, a read-only request from Marta proceeds without a pause. A request that would update a video's details or delete data comes back to her as a confirmation question before the tool runs.